**Schema cleanup when switching to Claude Sonnet 5.6**

An application that expects schema-shaped results from Claude Sonnet 5.6 needs a path for output that doesn't pass the schema, and its schemas need to be free of nonstandard keywords. Both tasks belong to every Messages API migration that uses structured outputs or strict tools, no matter the earlier model. Developers leaving Claude Haiku 4.5 or Claude Sonnet 4.5 have one more thing to search their code for and replace, a parameter named `output_format`.